**Our Skills already live in GitHub**

*We version our Agent Skills in a repo next to the rest of our code. With Managed Agents, can an agent pick them up from there, or is attaching them to the agent the only route?*

Loading from the repo is supported. Managed Agents offers two ways to supply Agent Skills. One is to attach them in the agent's `skills` array. The other is to load them from a GitHub repository that is mounted on the session, which matches your setup. The `container.skills` field belongs to the Messages API and is a separate mechanism. Managed Agents supports Skills for all models on the Claude API, Claude Platform on AWS, and Claude Models on Google Cloud (Anthropic managed).